Each `allowedWorkspaceFolders` entry in the managed configuration of Claude Desktop on third-party (3P) takes one of two forms: a plain path string or an object. The object form has three fields. `path` is the folder path, it is required, and subfolders are included. `mode` is `rw`, the default, or `ro` for read-only. `isDefaultSelected`, when `true`, shows the folder already selected on the new-task page. An object entry looks like this:

```json
{"path": "/Volumes/Shared/Reference", "mode": "ro"}
```